**`by_tenant_admin` in the Claude for Government Compliance API**

`by_tenant_admin` is a field that can appear on two audit event types in the Claude for Government Compliance API: `user.role_changed` and `user.seat_tier_changed`. A value of `true` means the change was made by a tenant administrator who is not a Primary Owner of the organization, and that it was a change an Owner cannot make. Granting the Primary Owner role is one example. In every other case the field is left out of the event.

```json
"old": "owner",
"new": "primary_owner",
"by_tenant_admin": true
```